# Design note: how `ant` decides where a request goes

`ant`, the Claude Platform CLI, often runs on machines whose environments hold variables exported for other tools. Two kinds of rule govern which credentials it uses: what selects a platform, and which one wins when several are selected.

## Selection

Claude Platform on AWS is selected by any one of `--aws-region`, `--aws-workspace-id`, `ANTHROPIC_AWS_WORKSPACE_ID` or an AWS API key. `AWS_REGION` and `AWS_PROFILE` alone select nothing. Most AWS machines set those two variables for unrelated reasons, so their presence says little about what the user wants from `ant`.

Claude in Microsoft Foundry follows similar logic. A Foundry key, a Foundry token or the `--foundry-resource` flag selects it. The variable `ANTHROPIC_FOUNDRY_RESOURCE` does not do so on its own, because a Claude Code setup can export it without any key or token.

Note the asymmetry in both cases: the flags `--aws-region` and `--foundry-resource` are enough, while the variables `AWS_REGION` and `ANTHROPIC_FOUNDRY_RESOURCE` are not.

## Precedence

Among these options, earlier entries override later ones:

1. An API key (`ANTHROPIC_API_KEY`), an auth token, or a profile named with `--profile`
2. Google Cloud settings
3. Claude Platform on AWS settings
4. Microsoft Foundry settings

A shell that exports both `ANTHROPIC_API_KEY` and `ANTHROPIC_AWS_WORKSPACE_ID` uses the API key. A shell with AWS settings and a Foundry key uses AWS. To see the outcome, run:

```sh
ant auth status
```